A developer who wants to build a Claude Code plugin from scratch, say one that manages database migrations, can start a guided end-to-end process with a single slash command:

```bash
/plugin-dev:create-plugin A plugin for managing database migrations
```

The text after the command is an optional description, following the form `/plugin-dev:create-plugin [optional description]`. This workflow, similar to the feature-dev workflow, comes from Anthropic's plugin-dev toolkit in the `claude-plugins-official` repository.